Tool changes by value is the Claude API feature behind the beta header `inline-tools-2026-09-15`. The `tools` array is fixed at whatever the first request sent and is repeated identically on every request that follows. Each later change, whether a new tool, a redefined tool or a withdrawn one, goes into the history as one appended `role: "system"` message. Preserved thinking verifies that the conversation ahead of a replayed `thinking` block is unchanged. Since appending leaves all previously sent content where it was, the thinking blocks from earlier turns continue to verify.